An administrator at a Claude Enterprise organization who wants to read the organization's default Claude Code managed settings programmatically can do so through the Claude Code Managed Settings API. That API is still in beta and is not offered to organizations outside Claude Enterprise. The Claude API operation for the job is Get RBAC Group Default Claude Code Managed Settings, sent as `GET /v1/organizations/claude_code/managed_settings/rbac_group_default`.